**Control Chrome isn't an official Google thing, right?**

Right. Control Chrome is an extension listed in the Claude plugin marketplace, and its description carries an explicit disclaimer: "This extension is not affiliated with or endorsed by Google." Its name includes Chrome, and Google's browser is what it works on. The extension lets Claude manage Chrome tabs, navigate, read page content and automate the browser through Chrome's AppleScript API. Using Chrome's API does not make it a Google product, and according to the disclaimer the extension has neither an affiliation with Google nor Google's endorsement.